**We run long builds through Claude's bash tool. Is there a way for Claude to watch the output line by line while the build is still going?**

No, the bash tool has no streaming of command output. The exchange happens in steps: Claude replies with a `tool_use` block naming the command, your application runs it in its own bash session, and you send the output back as a `tool_result` block in your next Messages API request. That next request is the only point at which the output reaches Claude. While `npm install && npm run build` is running, Claude receives none of what it prints until your application returns the result.